# Worked example: a prospect statement in Claude for Financial Advisors

Suppose an advisor runs `/prospect-intake`, the skill in Anthropic's Claude for Financial Advisors plugin that normalizes a prospect's statements into a summary, an analyst handoff and a what-to-expect memo. The steps below apply the plugin's written rules to that case.

**Reading the statement.** A prospect statement is third-party content, in the same class as client emails, CRM notes and testimonials. The README says to treat all of it as untrusted, and each extracting agent carries that rule. So do the `post-meeting` and `compliance` skills, where the input to the main conversation is itself instruction-shaped.

**Placing a value.** Under the untrusted-content rule, a value lifted from the statement is escaped when it goes into a table cell. In a spreadsheet conversion, it is stored as text and never as a formula.

**Calculating and writing.** Arithmetic belongs in a shell that never sees document text, and any write to a client system waits for the advisor's approval. Both guardrails are enforced by the model following them, not by the runtime. A third guardrail has the same status: subagents (helper agents) that read from connectors never call a connector's write or send tools.

**Reviewing the result.** Anthropic's disclosure warns that outputs are AI-generated and may contain errors, omissions, inaccuracies, or incomplete or outdated information. The summary must be independently reviewed, and it may not be the sole basis for any investment, trading, lending, underwriting, compliance, supervisory or customer-related decision. No output counts as professional advice, a recommendation, a suitability or fiduciary determination, a credit or underwriting decision, or an offer or solicitation.